Canva manages authentication for the connection between Claude and Affinity when the user is logged into the Affinity by Canva desktop app. Authentication passes through that desktop app, which also has to be running, along with Claude desktop, for the connection to be active. This is the arrangement that the Claude marketplace listing describes for the Affinity MCP server.